**Claude for M365: what it is and how it fits into the working day**

Claude for M365 is the name for a group of add-ins, powered by Claude, that run inside Microsoft 365 applications. There are four of them, one each for Excel, PowerPoint, Word, and Outlook, and they are called Claude for Excel, Claude for PowerPoint, Claude for Word, and Claude for Outlook.

The basic interaction is a chat about whatever is on screen. In Excel, PowerPoint, or Word that is the open file, and in Outlook it is the open email. A person can ask Claude to read the content, or can ask it to make edits. Work can also be carried from one of the four apps to another, and none of this requires leaving the app.

Moving between apps is supported by shared conversation state. The four add-ins have this state in common, which means that what took place in one app informs what Claude does in the next. If someone discusses a Word document with Claude and then switches to Outlook, the actions Claude takes in Outlook are informed by the earlier exchange in Word.

Typing is not the only way to give Claude instructions. Claude for M365 has a feature called Dictation, with which a person says a prompt aloud in place of entering it on the keyboard.